**Seeing how a charted metric was counted**

Owners of a metric need to know what logic sits behind a chart that appears in a team discussion. They can check it when the underlying data warehouse query is delivered next to the chart, in the very thread where someone asked for the number. This is how Claude Tag handles such requests once it has a warehouse connection: it executes the query itself, and both the query and the resulting chart land in the thread as artifacts.